**Q: Checking before I script this. If I rename a Claude Tag Bundle and send only the new name, its description and instructions stay put, correct?**

Correct. Update Bundle in the Claude Tag beta API is a partial update, so any field you leave out is unchanged. The endpoint changes a Bundle's name, description or instructions, where a Bundle is the object you attach to Slack channels or workspaces to grant Claude access.

Omitting a field never clears it. To clear `description` or `instructions`, send null or an empty string for that field. This request removes the description and leaves the name and instructions as they were:

```
POST /v1/organizations/claude_tag/bundles/{bundle_id}

{"description": null}
```

Some Bundles are managed in claude.ai, and updating one of those returns 400.